**Q: In what order do I fill in the operator account and the workspace for a Linked billing app in the Claude Console?**

Operator first, workspace second, both on the app's **Client authentication** tab. For a Linked billing app (beta on Claude Platform), the workspace setting stays hidden until an operator service account, the non-human account that bills your linked customers, has been saved.

1. Under **Operator service account**, select the service account and click **Save**.
2. Below it, **Default workspace for platform auth mode OAuth tokens** now appears. This is the app's `connection_token_workspace_id` setting.
3. Click **Choose workspace**, select a workspace that isn't archived and that the service account is a member of, and click **Save**.

These steps require the Admin role in your Claude organization.